Redoing the same work every month slows a financial close in two ways. A team that prepares its recurring journal entries manually each month can remove that bottleneck by automating the standard ones in its ERP system. A team whose reconciliations are slow because each month begins from scratch can move to continuous or rolling reconciliation instead. The close-management skill, part of Anthropic's finance plugin, gives these root causes and solutions in its list of common close bottlenecks.